A help desk vendor classifies old support tickets in bulk with a Rust program. Some tickets end up with no category, and the developer needs a log showing which requests worked, which failed and which ended some other way.

The Message Batches API reports an outcome per request. In the Claude API Rust SDK, each result line's `result` is a `MessageBatchResult` enum. `Succeeded(result)` carries `result.message`, and `Errored(result)` carries `result.error`. The remaining cases, canceled or expired, are identified by calling `.kind()`.

```rust
let mut results = client.messages().batches().results(&batch.id).await?;
while let Some(line) = results.try_next().await? {
    let id = line.custom_id;
    match line.result {
        MessageBatchResult::Succeeded(result) => println!("[{id}] {:?}", result.message.stop_reason),
        MessageBatchResult::Errored(result) => {
            eprintln!("[{id}] {:?}", anthropic::ErrorEvent::from(&result.error).kind());
        }
        other => eprintln!("[{id}] {}", other.kind()), // canceled or expired
    }
}
```

Each log line starts with the `custom_id` he assigned, which ties the outcome to its ticket.